A log-triage tool on Claude Haiku 5.5 costs far more per token on the days when it sends huge log dumps. The explanation is in Claude API pricing: Claude Haiku 5.5's rates depend on prompt length, with a dividing line at 100,000 tokens.

For prompts up to 100,000 tokens, the rates per million tokens (MTok) are $0.10 base input, $0.125 for 5-minute prompt cache writes, $0.20 for 1-hour cache writes, $0.01 for cache hits (reads of a cached prompt prefix) and $0.50 output. For prompts over 100,000 tokens, each rate is five times higher: $0.50, $0.625, $1, $0.05 and $2.50 in the same order. The output rate rises too, not just input. Trimming each log dump so that the prompt stays at or under 100,000 tokens keeps the request on the lower rates.